**Q: Only one of my repos involves MCP Apps. I thought Claude Code skills always had to live in my home folder. Can I keep this one to that repo?**

You can. Claude Code also supports a single-project install: copy the `create-mcp-app` skill, which scaffolds MCP Apps, to `.claude/skills/` in the project directory. After cloning with `git clone https://github.com/modelcontextprotocol/ext-apps.git`, run this on macOS or Linux:

```bash
mkdir -p .claude/skills && cp -r ext-apps/plugins/mcp-apps/skills/create-mcp-app .claude/skills/create-mcp-app
```

The Windows PowerShell equivalent is:

```powershell
New-Item -ItemType Directory -Force -Path .claude\skills | Out-Null; Copy-Item -Recurse ext-apps\plugins\mcp-apps\skills\create-mcp-app .claude\skills\create-mcp-app
```

The home-folder location, `~/.claude/skills/` on macOS and Linux, is for the global install that covers all projects.